**The math behind RAG and why it matters**

The math behind RAG (retrieval-augmented generation) with Claude includes three ideas. Normalization scales each embedding to a magnitude of 1.0. Cosine similarity measures the cosine of the angle between two vectors, from -1 to 1. Cosine distance equals 1 - cosine similarity. A developer who understands these ideas, along with the pipeline's steps from chunking to the final prompt, can work effectively with vector databases and debug a RAG system that isn't returning the expected results.